Michael Moore of Anthropic recommends that agents maintain an organization's estate map, its complete map of assets, so that it stays accurate. Agents can reconcile data from cloud accounts, identity providers, endpoint detection and response (EDR), network scans and code repositories, and add what investigations reveal. An agent can create the map and store it on existing infrastructure such as a cloud object store, a git repository or a database. His December 2026 article advises keeping a versioned backup outside core infrastructure and limiting who and what can read the map, because it could show an attacker where to go next.